Priya, a mobile developer, set up a check that runs before Claude Code uses a tool. She only cares about shell commands, yet her check starts on every tool call, whatever the tool.

The cause is the `matcher` in her `PreToolUse` hook group. In Claude Code, a hook is a handler run automatically at a lifecycle event, and for `PreToolUse` the matcher is tested against the name of the tool being called. Priya left it out, and a group with no matcher, or with `"*"`, activates on every occurrence of the event.

Setting it to `"Bash"` fixes that:

```json
{
  "matcher": "Bash",
  "hooks": [
    { "type": "command", "command": "${CLAUDE_PROJECT_DIR}/.claude/hooks/block-rm.sh", "args": [] }
  ]
}
```

With this value the group covers Bash tool calls and also Monitor commands.